**Q: Tool-result clearing fired in my Claude agent. How can I work out which file reads it removed?**

Reconstruct it from the message history, as the Claude Cookbook context engineering notebook (March 20, 2026) does in Python. Walk the assistant messages and list every `tool_use` block in order as `(turn, name, path)` in `tool_use_seq`. Take the entries before the last clearing turn and split them at `keep`, the number of recent tool uses whose results survive:

```python
last_clear_turn = clearing_events[-1]["turn"]
seq_before = [t for t in tool_use_seq if t[0] < last_clear_turn]
cleared_reads = [(t, p) for (t, n, p) in seq_before[:-keep] if n == "read_file"]
```

`clearing_events` is your own log of clearings by turn. Entries in `seq_before[-keep:]` survive, as do reads at or after that turn. The method considers only the last clearing event, so files cleared and then re-read may be misclassified if clearing fired several times.